**Can I switch a Claude Tag credential from basic auth to a bearer token in place?**

*Our vendor dropped username and password login. I expected to update the credential with a new `type` and keep the same record.*

That isn't possible. In the Claude Tag API (beta, available to Claude Enterprise organizations only), a Bundle credential's type can't change after it's added. Any update that includes the `auth` object has to contain `type`, and the value must be the credential's existing type, which here is `basic`.

To move to another type, delete the old credential and add a new one. Under `https://api.anthropic.com/v1/organizations/claude_tag/bundles/{bundle_id}`, send `DELETE /credentials/{credential_id}` for the `basic` credential, then `POST /credentials` with `auth.type` set to `bearer` and its `headers` list.